**The `source` block in `anthropic_beta_effective_spend_limits`**

`source` is a read-only block on every row of `items`, the list returned by the `anthropic_beta_effective_spend_limits` data source in the Anthropic Terraform provider (public beta). It has seven variants, each a nested set of attributes: `organization`, `organization_service`, `rbac_group`, `seat_tier`, `usage_tier`, `user` and `workspace`. The row's `scope` block has these same seven variants.

```text
items.source.organization
items.source.organization_service
items.source.rbac_group
items.source.seat_tier
items.source.usage_tier
items.source.user
items.source.workspace
```